**Why a silent retry can surprise the caller with charges**

An application that quietly resends a refused Claude request may hand its caller a second bill for server tool work. The tools execute once in the refused request and once more in any retry that carries no credit token. Surfacing either the added cost or the error lets the caller see what happened. The situation arises in fallback credit (beta, `fallback-credit-2026-07-01`) whenever the token must be thrown away after server tools have already run.